Switching between the Claude API and either Google Cloud offering (Claude Models on Google Cloud, Anthropic managed or Google managed) costs no model coverage for SDK refusal retries, and neither does switching to Microsoft Foundry (hosted on Anthropic). All four cover Claude Haiku 5.5; Sonnet 5.5 and 5.6; Opus 5, 5.5, and 5.6; Fable 5, 5.1, and 5.2; and Mythos 5, 5.1, and 5.2. That twelve-model set defines beta Messages API support there for client-side fallback.